More than roughly 10 items on a closing checklist is the point at which Anthropic's claude-for-legal corporate-legal plugin has Claude offer a dashboard view; a user request prompts the same offer at any size. The proposed dashboard has a sortable grid of item, owner, due date and days-to-due, a critical-path view organized by workstream, and status counts for done, in progress, not started and at risk. These instructions are part of the closing-checklist skill.